Step 07, "Create the evals," in the agent-building playbook of Anthropic's forward deployed engineering (FDE) team is where a team sets up the measurement of its agent. The measure is a golden dataset, meaning a set of real cases that pairs the inputs the agent sees with the outputs the work should produce. Abby Sticha published the playbook on December 7, 2026, in the article "How Anthropic's engineers turn ideas into AI agents." The step belongs to Phase 3 of a methodology with five phases and 13 steps.